Ten minutes before airtime, a radio station's call-screening assistant sends a request that loads the show's long briefing ahead of the first caller. The health monitor flags it as a failure because the reply is empty, while the producer wonders why an empty reply costs money.

Both observations are expected for a Claude API prompt cache pre-warm, a request sent with `max_tokens: 0` to store the prompt prefix in advance. It returns immediately with:

- `content: []`
- `stop_reason: "max_tokens"`
- a populated `usage` block

The monitor should treat that combination as success. Zero output tokens are billed, but the call is not free: the normal cache-write charge applies to the tokens reported in `cache_creation_input_tokens`, since the API processed the prompt and wrote it at the `cache_control` breakpoint.